Priya runs platform operations for a logistics company and keeps a spreadsheet of the URLs that Anthropic notifies on behalf of the whole organization. The spreadsheet drifts out of date, and she wants the real inventory. The Claude API has a beta call for this, List Organization Webhook Endpoints: `GET /v1/organizations/webhooks`, sent with the header `anthropic-beta: webhooks-2026-10-07`.

An organization webhook endpoint is an HTTPS URL that receives event deliveries and is owned by the organization itself, not by any one of its workspaces. The call covers only that kind. Webhook endpoints owned by a workspace are left out of the results, so Priya should not read their absence as a sign that they are gone. The call works once Anthropic has turned the feature on for her organization, and organizations with HIPAA readiness enabled cannot use it.